**Matching your voice and finding the shaky parts**

A manager reading a review drafted by Claude Cowork may want it to sound like their own writing and may want to know which parts to check before the rest. For structure and voice, the fix is a favored example placed in the folder that Cowork works from. For deciding where to start checking, the fix is one added line in the prompt: "flag anything you're not confident about."